# If-then rules: PHI and 30-day retention workspaces on Claude

Companies that offer zero data retention (ZDR) to some of their customers ("end customers") keep two workspaces on the Claude API, Claude Platform on AWS, or Claude Models on Google Cloud (Anthropic managed). An organization admin creates both and switches on 30-day retention for the one serving customers who aren't eligible. The rules below show how protected health information (PHI) interacts with that arrangement.

**If your Business Associate Agreement (BAA) covers PHI only when you use ZDR,** then PHI must not travel through the workspace with 30-day retention.

**If you need PHI with a model that requires 30-day retention,** then ask your Anthropic account team about a separate HIPAA-ready organization. Hold all PHI back until the team says that the organization is ready.

**If you are unsure which retention a workspace has,** then don't infer it from successful requests, because an incorrect setting raises no error. Have an organization admin open platform.claude.com/data-controls/retention, the Data retention page of the Claude Console, and select each workspace in the dropdown menu at the top when the page shows one. The admin should find:

- standard (30-day) data retention on the workspace for ineligible end customers, and
- no standard retention on the workspace for eligible end customers.

**If someone proposes the Default Workspace for either group,** then decline and create a dedicated workspace. On the Claude API, the Default Workspace is available to every user whose organization role permits API access.